**Event-level watchdog and keep-alive pings**

Claude Code's event-level watchdog aborts a stream when no response events parse, at 300 seconds by default. Arriving bytes, keep-alive pings included, also reset it, but only where the byte-level watchdog runs on a connection other than Amazon Bedrock, and only for a limited time without a parsed event. That time is about five minutes when bytes arrive at least every 10 seconds. A Claude apps gateway pings every 15 seconds, which makes it about 7.5 minutes, so a pings-only stream there ends after about 12.5 minutes at the default timeout.